**Q: What does the Python skeleton look like for a class that queries several RAG indexes at once?**

The multi-index RAG lesson in Claude Academy's course on Claude with Google Cloud's Vertex AI uses this `Retriever` pattern:

```python
class Retriever:
    def __init__(self, *indexes):
        self._indexes = list(indexes)

    def add_document(self, document):
        for index in self._indexes:
            index.add_document(document)

    def search(self, query_text, k=1, k_rrf=60):
        # Get results from all indexes
        all_results = [index.search(query_text, k) for index in self._indexes]

        # Apply reciprocal rank fusion
        # ... merge logic here ...
```

The constructor stores however many indexes you pass it. `add_document` hands each document to every index. `search` gathers each index's results and then applies Reciprocal Rank Fusion, which merges lists by rank position. `k` defaults to 1 and `k_rrf` to 60. The merge step is only a placeholder comment here, so it still has to be filled in.